Deshawn manages a support desk for a software company and uses Claude to send incoming tickets to the right team. Plain requests land correctly. The awkward ones do not: a customer who writes "I've been waiting two weeks" without asking for anything, or an angry message that mentions three problems at once.

The fix is to put examples of edge cases, meaning unusual or ambiguous tickets, into the routing prompt. According to the Claude documentation used in the July 2, 2024 Claude Cookbook guide on retrieval augmented generation, giving Claude such examples can improve its performance in routing support tickets. Types worth covering include implicit requests, emotional prioritization, intent versus routing, and issue prioritization. Deshawn can pull misrouted tickets of each type from his queue, pair each one with the team that should have received it, and add those pairs to the prompt.